All answers to one turn's browser calls return to Claude together, whether a call ran or was skipped after a failure. Without the tool runner, a loop over the beta browser toolset (Anthropic Python or TypeScript SDK) gathers the `tool_result` blocks in an array, `results`, and sends them as the `content` of one `user` message. Before that message comes Claude's complete reply under the `assistant` role. In TypeScript, both are pushed onto `messages`:

```typescript
messages.push({ role: "assistant", content: response.content });
// handle the turn's calls and fill results
messages.push({ role: "user", content: results });
```